Two modules in a ferry-timetable assistant call the Claude API differently. One makes ordinary calls, and the other asks for response headers. The maintainer wants both to log the identifier that Anthropic asks to see in failure reports, and assumes one module must be rewritten.

Neither needs rewriting, because the Anthropic Python SDK gives the request ID on both paths. A normal response object has `_request_id`, a public property despite its underscore. A response obtained through `.with_raw_response` has the `request-id` header in `raw.headers`.

```python
import anthropic

client = anthropic.Anthropic()
question = [{"role": "user", "content": "Explain what a tidal delay is."}]

message = client.messages.create(
    model="claude-opus-5-6", max_tokens=1024, messages=question
)
print(message._request_id)

raw = client.messages.with_raw_response.create(
    model="claude-opus-5-6", max_tokens=1024, messages=question
)
print(raw.headers.get("request-id"))
```

`_request_id` is itself populated from the `request-id` header. The property suits code that needs only the ID, and the raw form suits code that reads other headers too.